**Self-hosted sandboxes and Managed Agents across five platforms**

Self-hosted sandboxes are a Claude beta found on the Claude API and Claude Platform on AWS and nowhere else. Managed Agents is a beta on those two platforms and on Amazon Bedrock, where it uses a different SDK client and has fewer features. Bedrock has no self-hosted sandboxes. Google Cloud Vertex AI and Microsoft Foundry support neither feature.